An anomaly alert at a retail chain fires because employees appear to hold more conversations with Claude than usual. The alert reads List User Activity in the Claude Enterprise Analytics API, using the `chat` and `sessions` objects of `chat_cowork_unified_metrics`.

The developer should check the session rule announced on November 20, 2026 for Chat and Cowork unified before concluding that behavior changed. In chats it has reached, a session starts when Claude first successfully runs a Bash command, creates a file, or edits a file on a UTC day, and it ends with that day.

Two counts can move as a result. `sessions.distinct_session_count` can be higher, or lower for some users. `chat.distinct_conversation_count` can be higher, because a chat counts there on each day that it gets a message, even a message that counts in `sessions`. The alert's thresholds may need new baselines.